"What was new pipeline by region last quarter?" is the kind of everyday question that an employee can type in plain language and, according to one Claude marketplace listing, get answered the way the company's data team would answer it. The listing also promises "the lineage to prove it," and says every answer shows its source data, filters and calculations. The agent behind that listing is Coefficient SuperAgent.